**Fresh bucket first, or a call to Anthropic first?**

*The key that our Google Cloud Storage bucket had at activation can't be set as the default again. I've already picked a new bucket name for our Enterprise Frontier Safeguards (beta) customer-owned storage and I'm ready to start over.*

Contact your Anthropic account team first. That conversation comes before you register a new bucket with a new name and before you apply a new setup file from a new empty folder. The same order holds if the original key is fine and you simply want to use a different one. Meanwhile, leave enabled any other key that served as the bucket's default, since objects written under that key stay encrypted with it.